An engineering director wants to see add-on usage by developers in their coding tool, apart from what office staff do elsewhere in Claude. His dashboard needs a fixed list of places to choose from.

The `product` dimension of Get Plugin Usage, `GET /v1/organizations/analytics/plugins` in the Claude API's beta organization analytics, has exactly three values: `chat_cowork_unified`, `claude_code` and `cowork`. These are the only surfaces with plugin attribution. For Claude Code alone:

```
GET /v1/organizations/analytics/plugins?date=2026-06-02&filter[]=product:claude_code
```

One value is conditional. As a filter, `chat_cowork_unified` is accepted only where Chat and Cowork unified, meaning Cowork's features inside claude.ai chat, is available. The dashboard should offer that option only where the feature is available.